**Q: Saving a plugin edit in claude.ai always holds it for the content scan first, correct? Claude Enterprise, scanning enabled.**

Not always. On an unpinned organization-owned plugin, a version saved in claude.ai or stored by a Git synchronization might wait for its scan, and otherwise it is served at once. Your tooling should handle both outcomes.

When a version does wait, it is stored while members keep the version they had. The plugin's two pointers then differ: `latest_version_id` (newest version) and `served_version_id` (what members get).

Waiting also happens in two other cases. On a member-owned plugin, a version saved in claude.ai or stored by a Git synchronization can wait the same way. On a pinned plugin, a version saved in claude.ai can wait too.